**The cert check printed OK on Helm. Am I finished with that cluster?**

Not yet. When you replace a certificate authority (CA) and key that you supplied to a Claude Enterprise MCP tunnel, a passing check is followed by a restart in each cluster:

```bash
kubectl -n mcp-tunnel rollout restart deployment/mcp-tunnel &&
  kubectl -n mcp-tunnel rollout status deployment/mcp-tunnel
kubectl -n mcp-tunnel get pods -l app.kubernetes.io/component=gateway
```

Two conditions have to hold before you move on. The rollout must have ended, and the gateway pod listing must show no old pod. Use your install's name where it isn't `mcp-tunnel`. The tool-call test comes once every install serves the new certificate, and the old CA is revoked only after that test passes.